No API key is required to let Claude work with datasets and training runs on Adaption. Instead, the user signs in to their Adaption account through OAuth and selects the organization that Claude can access. This is how authentication works for Adaption, the Claude marketplace plugin for preparing training data and fine-tuning models.